An operations manager at an investment firm opens and winds down data rooms often, and before adding a plugin to Claude she wants to know whether it covers a project from start to finish. The Ideals plugin for Claude, which lets users run an Ideals data room from Claude, lists six project and account tools. Three concern the project itself: create_project, close_project and cancel_closure_schedule. The other three retrieve information: get_corporate_accounts, get_current_user and get_attributes. Going by their names, she can see a tool for starting a project, one for closing it, and one for cancelling a scheduled closure if a deal runs longer than planned. The marketplace listing gives these tools by name only, among a longer set that also covers users, groups, folders, documents, questions and activity logs.